Building a request address for Zoom's forecasts, imports, organizational groups, reports or schedules endpoints takes two fixed pieces. The first is the base URL, `https://api.zoom.us/v2`. The second is the prefix `/workforce-management/`, which starts every path that the Zoom plugin's reference file `workforce-management.md` lists for the Zoom Workforce Management API. That plugin is part of Anthropic's `knowledge-work-plugins` repository. Joined together for the schedules endpoint, the pieces give:

```
GET https://api.zoom.us/v2/workforce-management/schedules/agents
```